**Q: My agent gains and loses tools as it runs. Every edit to `tools` wipes my Claude prompt cache. Fix?**

Leave the top-level tool definitions alone and send `tool_addition` or `tool_removal` blocks instead. Tools render first in a Claude API prompt, ahead of the system prompt and messages, so adding or removing one there invalidates all three cache tiers. The blocks carry the change in a system message inside `messages[]`, after the cached prefix, which stays valid.

This is a beta feature. Send either of two beta headers: `mid-conversation-tool-changes-2026-07-01` or `inline-tools-2026-09-15`. Model support is limited too: Claude Opus 5.6 and Claude Sonnet 5.6 are among the models that have it, and Claude Sonnet 5 does not.